Reviewing a colleague's pull request, Farah sees an agent definition with a field that her own checkout doesn't seem to know about. Both developers build agents for an inventory tool in TypeScript, but her branch has an older dependency lockfile than his.

The field is `execution_identity`, which belongs to agents in Managed Agents. It arrived in version 0.8.0 of the AWS SDK package in Anthropic's TypeScript SDK repository (anthropic-sdk-typescript), released on 2026-10-14 as an API feature.

Farah should update the package to 0.8.0 or later. One side effect deserves attention: 0.8.0 also added native OpenTelemetry tracing, so an app that registers a global tracer provider gets spans from the SDK after upgrading, unless it passes `openTelemetry: false` to the client or sets `ANTHROPIC_OPEN_TELEMETRY=false`.